An analyst at an accounting firm knows that colleagues lean daily on a skill enabled on their Claude accounts. She adds up every row of the plugin report, including the catch-all one, and still cannot find that activity.

She is looking in the wrong report. The Claude API endpoint `GET /v1/organizations/analytics/plugins` measures plugin usage, and skill use recorded without any plugin appears in none of its rows. The `third-party` row does not pick it up either, because that bucket is for plugins whose name the reporting client did not provide. Outside the Cowork and Claude Code sessions that the Claude desktop app runs, this uncounted use can include skills enabled on a member's account, which may be her case.

To track skill use, she should call the `/skills` analytics endpoint and keep `/plugins` for questions about plugin installs and invocations.